**First item in `content` is a sentence like "I'll list the Python files for you." No command in it. Did Claude skip the bash tool?**

Check `stop_reason` and the rest of the array. When Claude uses the bash tool through the Messages API, the response has `stop_reason: "tool_use"`, and `content` can open with a `text` block before the tool call arrives:

```json
"content": [
  {"type": "text", "text": "I'll list all Python files in the current directory for you."},
  {
    "type": "tool_use",
    "id": "toolu_01A09q90qw90lq917835lq9",
    "name": "bash",
    "input": {"command": "ls *.py"}
  }
]
```

Look for the block with `type` set to `tool_use` and `name` set to `bash`. The command your application should execute is in `input.command`, not in the text.